An operations manager at a publishing house hears that no employee-installed plugin can add a tool any more. There is no allowlist, but policy names an MCP server whose name is made only of symbols.

That name is the cause. At `tool.register`, Claude Code's sec-default mod compares names after folding them: characters outside letters, digits, `-` and `_` become `_`, letters go to lower case, and runs of `-` and `_` collapse to one `_`. A server name with no letter or digit in it folds to nothing.

Such a name cannot be told from any other name. So while the policy names a server whose name folds to nothing, the mod refuses every registration from the `user` tier, the tier where the plugins a person installs sit.